**Q: Google Cloud lists an Anthropic managed and a Google managed option. Does only one get Resumable Messages? And what else is there if we skip AWS?**

Both have it. Resumable Messages, which resumes a paused Claude turn in a later request, is in beta on four platforms outside AWS:

- Claude API
- Claude Models on Google Cloud (Anthropic managed)
- Claude Models on Google Cloud (Google managed)
- Microsoft Foundry

One billing difference is worth knowing when you choose between the Google Cloud options. On the Google managed one, a change to `max_tokens` or the order of a request's JSON fields can cause another prompt cache write.